Before moving a personal Claude account into a Team or Enterprise organization, check your skills list and save copies of the skills you wrote. The order matters: the downloads need to happen first and the migration second. The reason is that one type of skill is left behind in the move, namely custom skills, which are those you built for your own workflows such as generating emails or applying brand guidelines.